During a long run toward a completion condition in Claude Code, you may want to see the token spend so far, the elapsed time, the number of evaluated turns, the condition itself and the latest reason given by the model that checks it. Two of these, the reason and the turn count, are missing until the first evaluation has taken place. All of them belong to the status view, which you open by typing `/goal` with nothing after it.